**Each thinking block has its own record**

A thinking block's signature is the reference point for the prefix check on models with preserved thinking, such as Claude Fable 5.2. The API takes what stands before the block in the current request and compares it with what the signature recorded when the block was produced. The most recent request isn't consulted. Sessions, IDs, and users aren't considered either, only content, so a new request or a forked conversation carrying identical content passes.